A ski resort's web team sketched its plan on a whiteboard: send every trail description to Claude in one bulk job, wait, then "call Results." The C# developer who picked up the ticket could not turn that last step into working code.

The job uses the Message Batches API, and in the Anthropic C# SDK the step has a different name. `client.Messages.Batches` has no `Results` method. Batch output comes from `ResultsStreaming`, which takes the batch's ID and is consumed with `await foreach`:

```csharp
await foreach (var item in client.Messages.Batches.ResultsStreaming(batch.ID))
{
    Console.WriteLine(item.CustomID);
}
```

Here `client` is an `AnthropicClient` and `batch` is the object that `Create` or `Retrieve` returned. The loop runs after `batch.ProcessingStatus` equals `"ended"`. Each `item` carries the `CustomID` label of its request and a `Result` with the outcome, and items can arrive in any order.